Marcus changed employers, picked a new Discord name, and then dropped out of his Model Context Protocol (MCP) working group for a whole season while settling into the job. Coming back, he finds outdated details next to his name and is unsure whether he still holds his standing.

Two rules for WG Members, a group's sustained contributors, apply here. Each WG Member keeps their name, organization and Discord handle current in the group's member list, so Marcus should get his new employer and handle recorded. Member lists live in the modelcontextprotocol/access repository on GitHub.

The second rule covers absence: a WG Member who does not participate for 3 consecutive months is moved to emeritus status. If Marcus was away that long, he may return by demonstrating renewed participation in the group.